An admin who has just launched Claude in the team's Slack workspace needs to know that it works, and the place to find out is Slack itself. Any channel in the workspace paired with Claude Tag will do, including the ones selected at launch. Start by confirming that Claude answers a mention. After that, match the remaining checks to what was connected: test a tool if Claude was given one, and test GitHub if it was linked. These three checks make up setup verification for Claude Tag on Team and Enterprise plans.